One Claude Messages API outcome requires throwing the response away and running none of the tool calls that it contains. It arises in the rare case where structured outputs or strict tool use yield output that departs from the schema. An application recognizes the case by reading `stop_reason`, the field that says why generation ended: on models later than Claude 5.5, the value can be `schema_enforcement_failed`.